**Say I get stuck on how something works in FINNY. Can Claude look up FINNY's own documentation for me through the connector, or does it only handle campaign data?**

It handles help content too. The FINNY connector for Claude can search the FINNY help center, and it can read full help articles from it. A FINNY user with a how-to question asks it in plain language, the same way they would ask about campaigns or prospect uploads. The connector's tool list includes `search_help_center` and `get_help_article`. This help center access is one of five capabilities on the connector's listing, next to viewing campaigns, reviewing campaign results, uploading prospects and following upload progress.